Old sandboxes and the console hosted on your server keep using the earlier URL paths after self-hosted Claude Managed Agents moves up from release 0.16.0 or earlier, while the new release calls a different prefix. A proxy or firewall with path-based rules therefore needs copies of those rules, not replacements. Retain everything written for `/cma-onprem/` and duplicate it for `/cma-server/`. Without the duplicates, requests to the upgraded server can fail, and deleting the originals takes away rules that the console and older sandboxes depend on.